A presentation specialist at a bank is setting up the top of a one-page document about a business being sold. The company's name cannot appear, so she asks what should stand in its place.

The teaser skill in the Investment Banking plugin, part of Anthropic's GitHub repository anthropics/financial-services, specifies three items for the header of a teaser, the anonymous profile sent to buyers in a sell-side M&A process. The first is a deal code name in the form "Project [Name]". The second is a sector descriptor, for which the skill gives the example "Leading Specialty Industrial Services Platform". The third is the label "Confidential — For Discussion Purposes Only". The code name lets everyone refer to the deal, and the descriptor signals the kind of business, while the actual name stays off the page.